**Measuring stale thinking without changing model input**

An operator wants to know how often production requests to Claude Opus 5.5 carry thinking about content that has since changed, and wants the measurement to leave the model's input alone. Such blocks fail the prefix check, and on this model they might pass through with no error. Setting `prefix_mismatch_behavior` would change the outcome, so it stays unset. The operator adds only the beta header `thinking-binding-controls-2026-08-01`, which has no effect on what the model receives, and records the array it puts in each Claude API response: `input_transformations`.